Half the staff at an architecture firm also belong to a partner's Claude organization that doesn't use the Enterprise Admin Console. The firm's IT lead, Hana, manages Claude Desktop through that console, but people keep clicking **Not now** on the **Switch and restart** prompt and never land on her settings. Her reminder emails aren't working.

Hana can remove the **Not now** choice. She goes to **Organization settings > Desktop 3P > Connection** and, under **Desktop sign-in**, turns on the **Require this organization in Claude Desktop** switch. The prompt then appears the next time Claude Desktop starts or the user signs in, and the user can't dismiss it. Browsers aren't affected. A device whose managed profile sets an inference provider or bootstrap keys shows no prompt while the app is open on that profile's configuration.